Guessing names isn't working for Hamid. He maintains a pharmacy-delivery route app, prefers to manage Claude Code add-ons through a marketplace, and can't work out what to type to get Anthropic's API reference pack that way.

The pack is the `claude-api` skill, an open-source Agent Skill that gives Claude current Claude API documentation. As a Claude Code plugin, its identifier is `claude-api@anthropic-agent-skills`. The part after the `@` differs from the marketplace path, `anthropics/skills`. Add the marketplace first, then install:

```text
/plugin marketplace add anthropics/skills
/plugin install claude-api@anthropic-agent-skills
```

Hamid can also let Claude Code handle both steps by sending it this prompt:

```text
Install the claude-api plugin from the anthropics/skills plugin marketplace
```

The plugin route is optional, since the skill already ships bundled with Claude Code.